A streamed tool call in the Messages API arrives in a fixed order: the tool's name comes first, and the tool's input follows in pieces. It resembles a friend reading a phone number aloud, who says whose number it is before giving the digits a few at a time. For a call to `lookup_project_status`, the name is known from the opening event, while the project ID that forms the input is assembled over later events. This ordering was shown in September 2026 with Claude Sonnet 5 (`claude-sonnet-5`), and results may differ on newer models.